**Repository and run-starter names left out when loading flags**

Because no feature flag makes use of the repository's name or the name of whoever started a run, Claude Code stopped including either when loading flags. The change arrived on January 5, 2027 with version 2.1.359. It applied to Claude Code when it runs in GitHub Actions.